Before moving a ferry company's booking assistant from Claude Haiku 4.5 to Claude Haiku 5.5, its developer wants a checklist of what will stop working, separate from what merely behaves differently. Claude Haiku 5.5 has five breaking changes, each with a fix:

1. Manual extended thinking returns an error. Replace `budget_tokens` with adaptive thinking, in which the model decides when and how much to think.
2. Sampling parameters can return an error. Omit `temperature`, `top_p`, and `top_k`.
3. Assistant message prefill returns an error. End `messages` with a user turn.
4. The `computer_20250124` tool returns an error. Use `computer_toolset_20260801`; on Amazon Bedrock, `computer_20251124` also works.
5. Changing earlier turns invalidates thinking blocks. Keep conversations append-only when sending thinking blocks back.

Searching the booking assistant's code for those identifiers, and for any logic that rewrites past turns, covers all five.